`kms_key` lets a self-hosted Claude Managed Agents server use AWS KMS or Google Cloud KMS for its agent identity private key, the key that signs short-lived tokens naming each agent. Its counterpart, `key_secret`, uses your secret manager. Either setting keeps the private key out of files, unlike `key_file`, which points to a path such as `/run/cma-server/agent-identity/signing-key.pem`.